"Best Practices for Government: IT Modernization with Claude" is an on-demand webinar from Anthropic intended for CIOs and IT modernization leaders at U.S. public sector organizations. It lists four things that viewers will learn: where to start, how to keep their team in control, how to modernize securely, and what's new from Claude for the public sector.